**`ServiceAccountWorkspaceMember` response object**

`ServiceAccountWorkspaceMember` is the object that the Claude API returns with status 200 from Update Service Account Workspace Member, the endpoint that changes a service account's role in a workspace. The example response has six fields. Among them, `implicit` is a boolean and `type` has the value `"service_account_workspace_member"`:

```json
{
  "created_by_actor_id": "created_by_actor_id",
  "implicit": true,
  "service_account_id": "service_account_id",
  "type": "service_account_workspace_member",
  "workspace_id": "workspace_id",
  "workspace_role": "workspace_admin"
}
```